**Q: Our company runs Slack Enterprise Grid. What's the Grid's resource ID in the Claude Tag API, and which workspaces count as ours?**

There's no such ID. A Slack Enterprise Grid groups several workspaces under one company, but the Grid itself isn't a resource of the Claude Tag API (beta, for Claude Enterprise organizations only) and has no ID in it.

Ownership follows the connection. While your organization has an active connection to a Grid, it also owns every workspace in that Grid that no other organization has connected. A workspace is set up when Claude Tag holds a settings record for it. Once a workspace owned through the Grid is set up, the API treats it like any other workspace.